**Which library connects a .NET Standard 2.0 project to Claude?**

Projects on .NET Standard 2.0 or any later version meet the requirement of the official C# library for the Claude API. A team building such an application, including one that wants `IChatClient` integration, pulls the library from NuGet with a single command:

```bash
dotnet add package Anthropic
```

What that installs is the Anthropic C# SDK, whose job is to give C# code convenient access to the Claude API.